A geology consultancy is moving its field-report assistant to Microsoft Foundry (hosted on Azure) from Claude Models on Google Cloud (Google managed). The assistant relies on Claude condensing months of survey discussion automatically, so the migration checklist needs every model that would lose that support.

The feature is threshold compaction, a Messages API beta that summarizes older context at a token threshold and requires the beta header `compact-2026-01-12`. Ten models are supported on the Google-managed offering and on Microsoft Foundry (hosted on Anthropic), yet are absent from the supported list for Microsoft Foundry (hosted on Azure):

- Claude Fable 5.2, Claude Fable 5.1 and Claude Fable 5
- Claude Mythos 5.2, Claude Mythos 5.1 and Claude Mythos 5
- Claude Opus 5.6, Claude Opus 4.7 and Claude Opus 4.6
- Claude Sonnet 4.6

A route that uses one of these needs a supported model, such as Claude Opus 5.5.